A commercial cleaning owner asks for new leads and wonders what form the results will take. He does not want a raw text file.

The grow-pipeline skill in Anthropic's small-business plugin delivers its pipeline package, meaning the prospect list and drafted outreach from a run, according to the owner's stored preference, and it never defaults to a markdown file. Claude checks the `Output preference` value in the `## Business context` block. The rule comes from the plugin's shared style guide, `../../shared/artifact-style.md`.

If his preference is "best for skill," grow-pipeline uses the visual artifact, an HTML page in the house style. The reason is that this output is a list the owner works from, not prose. Markdown is delivered only when the stored preference asks for it.